`statusLine` and `fileSuggestion`, the Claude Code keys for a custom status line and a custom `@` file suggestion command, can be narrowed to managed settings, meaning only the values an organization deploys are read. Three conditions cause this:

- `allowManagedHooksOnly` is set.
- `disableAllHooks` is `true` outside managed settings once settings precedence has been applied.
- Claude Code was started with `--safe-mode`.

Narrowing is the second decision. An earlier check turns both keys off entirely when managed settings set `disableAllHooks` or the folder isn't trusted.